When both speed and intelligence matter and a product wants the best mix of the two, the fitting model in Anthropic's current lineup is Claude Sonnet 5.6. A different profile, such as labeling a large stream of product reviews where each call has to return quickly, counts as high-volume and latency-sensitive. Work of that kind, which includes classification, extraction and routing, is what Claude Haiku 5.5 is for.